The `betas=["inline-tools-2026-09-15"]` argument to `client.beta.messages.create` enables mid-conversation tool changes (beta) in the Anthropic Python SDK. This call to `claude-opus-5-6` declares `get_weather`, then withdraws it after the first user turn with a `tool_removal` block. The `tools` list is never edited, so earlier turns stay byte-identical and the prompt cache still hits.

```python
client = anthropic.Anthropic()

response = client.beta.messages.create(
    model="claude-opus-5-6",
    max_tokens=1024,
    betas=["inline-tools-2026-09-15"],
    tools=[
        {
            "name": "get_weather",
            "description": "Get the current weather for a location.",
            "input_schema": {
                "type": "object",
                "properties": {"location": {"type": "string", "description": "City name"}},
                "required": ["location"],
            },
        },
    ],
    messages=[
        {"role": "user", "content": "Say OK."},
        {
            "role": "system",
            "content": [
                {
                    "type": "tool_removal",
                    "tool": {"type": "tool_reference", "name": "get_weather"},
                },
            ],
        },
    ],
)
```